**`user_profile_id` in Update Workspace**

`user_profile_id` is the ID of a user profile to attach to a Workspace through Update Workspace (`POST /v1/organizations/workspaces/{workspace_id}`) in the Claude API's beta organization API. After it is set, every inference request through the Workspace must name this user profile, and the API rejects a request that names none or a different one. The value can't be replaced or removed, though sending the same ID again changes nothing. The user profile can't be deleted until every Workspace that has it is archived.

```json
{ "user_profile_id": "<user profile ID>" }
```